Owen has a C# method that looks up weather alerts, and his server for Claude for Desktop starts, but he has not yet done anything to turn that method into something the model can call.

In the Model Context Protocol (MCP), such a function is a tool: the LLM can call it with user approval. The C# MCP SDK defines tools with attributes. The class is marked `[McpServerToolType]`, each tool method is marked `[McpServerTool, Description("...")]`, and the file imports `ModelContextProtocol.Server` and `System.ComponentModel`:

```csharp
using ModelContextProtocol.Server;
using System.ComponentModel;

[McpServerToolType]
public static class WeatherTools
{
    [McpServerTool, Description("Get weather alerts for a US state code.")]
    public static async Task<string> GetAlerts(
        HttpClient client,
        [Description("The US state code to get alerts for.")] string state)
    {
        // tool logic
    }
}
```

Owen's `Program.cs` sets up the server with `builder.Services.AddMcpServer().WithStdioServerTransport().WithToolsFromAssembly()`.